# `disabled_features` and `access_policies` compared

The Claude for Office add-in, configured with the claude-for-msft-365-install plugin in Anthropic's anthropics/financial-services repository, has two configuration keys that switch features off. They overlap in the simplest case and differ in everything beyond it.

`disabled_features` is one flat list. Each feature is either on for every user or off for every user. `access_policies` is a JSON list of IAM-shaped statements, each of which allows or denies a feature. Together the statements decide which features are available and under what conditions. The plugin's access-policies command describes it as the add-in's access-control mechanism going forward.

| Goal | `disabled_features` | `access_policies` |
|---|---|---|
| Feature off for everyone | Yes | Yes, with a `deny` that has no `resource` |
| Feature off only on certain documents | No | Yes, by adding a `resource`, such as a sensitivity label |
| Feature off except on approved documents | No | Yes, with `"effect": "allow"` |
| Block attributed in UI copy and telemetry | Limited | Yes, through a per-statement `description` and source |

The first row is an exact equivalence. These two settings have the same effect, which is that no user may author skills:

```
disabled_features='skills.authoring'
```

```json
{ "effect": "deny", "action": "skills.authoring" }
```

Because the statement names no `resource` (the part of a statement that limits it to particular documents), it applies everywhere. Anything that could go in `disabled_features` can therefore be written in `access_policies` too.

The access-policies command advises that new deployments start with `access_policies`. The flat list has not been withdrawn: `disabled_features` remains supported for the simple case of turning a feature off for everyone.